Halfway through designing a trial database, a data manager realizes the team has never agreed on whose results count in which table. Some patients will be assigned a treatment and never take it, and others will take it irregularly. Section 9.3, Populations for Analyses, of `FDA-Clinical-Protocol-Template.md` in the clinical-trial-protocol skill (Anthropic's anthropics/healthcare repository) settles this in the protocol itself.

It asks investigators to clearly identify and describe the analysis datasets, for example by saying which participants each one includes. As a guide, the template lists the Intention-to-Treat (ITT) Analysis Dataset, the Modified Intention-to-Treat Analysis Dataset, the Safety Analysis Dataset, the Per-Protocol Analysis Dataset, and other datasets that may be used for sensitivity analyses. The list is not exhaustive and not mandatory in full: a protocol may include any or all of them, and is not limited to them.